A support-ticket triage team keeps arguing about which of their savings experiments on Claude count as wins. One person points to the bill, another to accuracy, and the standard shifts after each run.

An eval-driven cost-reduction search settles this with adoption gates, registered before round 1. Any candidate change, whether a prompt edit, an effort cut or a model swap, is adopted only if all three pass:

1. **Quality band:** the held-out score is within a named band of the incumbent, the current configuration.
2. **Cost margin:** the candidate is strictly cheaper beyond a registered margin, at the stated pricing basis.
3. **Mechanism:** the predicted cause of the saving appears in the measurements.

The team writes down the band and the margin before the first run, and predicts each candidate's mechanism before measuring it. Passing two gates out of three is a rejection.